A family office analyst sees the yields on her bonds but cannot tell how they compare with prevailing rates in the market. She wants each holding measured against a curve.

Step six of the `/review-fi-portfolio` command, "Curve Context", makes that comparison. The command is part of the partner-built LSEG Financial Analytics Plugin in Anthropic's GitHub repository anthropics/financial-services. It tells Claude to call the `interest_rate_curve` tool for the portfolio's primary currency. With that curve, Claude is to compute the spread to curve for each bond, meaning the gap between the bond and the curve, and to assess the curve environment.

The instruction names the primary currency, so if most of her portfolio is in one currency, that is the curve the step requests. The final report presents curve exposure alongside its other parts.